Tax parameters are one of the areas Claude can manage through the Check Payroll API, the interface of the US payroll platform Check. For employee tax parameter settings, the Check server's Claude marketplace listing shows a pair of tools, `bulk_get_employee_tax_param_settings` and `bulk_update_employee_tax_param_settings`. Exemptible taxes are named in `bulk_update_exemptible_taxes`, and company tax elections in `create_company_tax_elections`.